A pull request at a wedding photography platform reverts yesterday's cluster settings to undo an unrelated typo. Yesterday, though, was also when the team moved Claude's private connection off an exposed credential.

The reviewer should inspect `tunnel.connectTokenSecret`. On a Helm install of a Claude Enterprise MCP tunnel where the team stores the token itself, that value names the Kubernetes Secret holding the connect token, the credential the cluster connects with. Replacing a leaked token means creating a new Secret and pointing this value at it.

Two moves are off limits afterward: setting the old name again, and rolling back to a revision that names it. Both lead to the Secret that holds the leaked token. The typo fix has to leave the new name in `tunnel.connectTokenSecret`. The Helm instructions also apply to Argo CD or `kubectl apply` wherever those tools have none of their own.